**Got `found` with an empty `labels` list from Inference hooks. Does that mean the file is clean?**

No. In Claude Enterprise Inference hooks file checks (beta), a file frame whose `sensitivity_labels.type` is `found` doesn't promise a full inventory. The `labels` list of Microsoft Purview sensitivity labels may be empty, and it may also be incomplete. So when none of the `label_id` values match your blocked GUIDs, you still haven't shown that the file is free of your organization's labels.

For the empty case specifically, have your AI security server apply whatever policy you use for unlabeled files. Avoid returning allow solely on the grounds that no label turned up.